Priya maintains a small backend that logs responses from the Claude API's beta Messages endpoint, `/v1/messages`. She does not want a separate parser for every browser action and wonders whether one function can read them all.

It can, because the browser tool use blocks have the same outer shape. `BetaBrowserListTabsToolUseBlock`, `BetaBrowserMiddleClickToolUseBlock`, `BetaBrowserMouseMoveToolUseBlock`, `BetaBrowserNavigateToolUseBlock`, `BetaBrowserNewTabToolUseBlock` and `BetaBrowserReadConsoleToolUseBlock` each carry `type: "tool_use"` (the default), an `id` string that matches `^[a-zA-Z0-9_-]+$`, an `input` specific to the tool, the tool's `name`, `toolset_name: "browser"`, and an optional `caller`. A `read_console` block, with a made-up `id`, looks like this:

```json
{
  "type": "tool_use",
  "id": "example_01",
  "input": { "tab_id": null },
  "name": "read_console",
  "toolset_name": "browser"
}
```

Priya's function can read the shared fields once and then switch on `name` to interpret `input`.